**Q: Imported my zip on the new laptop and my scheduled tasks aren't running. Did they get lost? Same worry about my skills and plugins.**

They may simply be turned off. A Claude Desktop export zip file for Claude for Government includes skills you saved, plugins you uploaded, and your scheduled tasks. They arrive turned off, and you turn on the ones you want on the new computer.

Each kind imports only if your organization allows it. If you see "Not allowed by your organization," ask your administrator to allow that kind of data; the switches are **Let members create skills**, **Let members add their own plugins**, and **Scheduled tasks**. Then restart Claude Desktop, import the same zip file again, and click **Import as my own**.